**When I paused my agent (self-hosted Claude Managed Agents), it interrupted a destructive tool call. That call is gone for good, correct?**

Not necessarily. A pause interrupts the agent's running sessions, but the interrupted call can come back. Once you unpause the agent and the session receives its next message, that call can run a second time, in a sandbox that has the same `/workspace` files.

To rule out the repeat, archive the session. Archiving is permanent and the session can lose `/workspace` afterward, so follow all the sandbox stop steps and copy out the files you need before you archive it.